`MCPError`, imported from `mcp` in the Model Context Protocol (MCP) Python SDK (2.4.0 or higher), is the exception that the Python "Build an MCP client" tutorial catches around `call_tool`. A rejected call does not end the query. The client returns it to Claude as a failed `tool_result`, which gives the model the chance to correct its mistake. Every `tool_use` block still needs a matching result.

```python
try:
    result = await self.client.call_tool(tool_use.name, tool_use.input)
except MCPError as error:
    tool_results.append(
        {
            "type": "tool_result",
            "tool_use_id": tool_use.id,
            "content": f"Tool call {tool_use.name} failed: {error}",
            "is_error": True,
        }
    )
    continue
```